Before choosing a language for a ferry operator's passenger assistant, a developer estimates how much code it will take to show replies as they are written and then swap in the finished version. The assistant runs on Claude Managed Agents, where live previews stream fragments to connections that pass `event_deltas[]`.

The Python, TypeScript and Go SDKs ship an accumulator helper that implements this reconciling. In any other SDK, the logic is applied by hand to the generated event types:

1. On `event_start`, create an empty entry for the announced `id`.
2. On each `event_delta`, append `delta.content.text` to `(event_id, delta.index)` and render it.
3. When the buffered `agent.message` with that `id` arrives, discard the preview and render the message's content.
4. On `span.model_request_end`, close anything still unreconciled.

Either way, each stream connection gets its own accumulator instance.